An online course builder wants Claude to write a syllabus first and a set of quizzes second, each checked against its own list of requirements. The developer's first idea is to submit both jobs together.

In Claude Managed Agents (beta), each job is an outcome: a `user.define_outcome` event with a description and a rubric that a grader scores. A session runs one outcome at a time, so the two jobs are chained. The app sends the syllabus outcome, then waits for its terminal `span.outcome_evaluation_end` event, the one whose `result` is `satisfied`, `max_iterations_reached`, `failed` or `interrupted`. Only then does it send the `user.define_outcome` for the quizzes.

A `needs_revision` result is not terminal. It means the agent is starting another iteration on the syllabus, so the quiz outcome has to keep waiting.